"Why would software catch a bad command better than my engineers do?" asks a security analyst who is reviewing a proposal to stop approving each coding-agent step by hand.

The proposal concerns auto mode in Claude Code, where a classifier evaluates each action and blocks those that look potentially harmful. Anthropic reported three findings in its article of August 7, 2026. First, in internal evaluations, the classifier caught more dangerous actions than developers did when clicking through permission prompts by hand. Second, the classifier's performance held up under third-party red-teaming. Third, because sessions pause less often, Claude works 9x longer between interruptions than under the previous default, a figure that covers all Claude Code usage.

The analyst should record these as Anthropic's own reports. The comparison with developers comes from internal evaluations, while the red-teaming was done by a third party.